**Q: My Ruby MCP client has a `rescue` around every tool call, so failing tools are covered, aren't they?**

Not fully. A Ruby client for the Model Context Protocol (MCP) shouldn't count on a failing tool to raise an exception. Check the `isError` flag on each tool result, and forward it to Claude as `is_error`. The Ruby client in the "Build an MCP client" tutorial reads the flag from the result of a tool call like this:

```ruby
result.dig("result", "isError")
```

It then includes `is_error`, along with the `tool_use_id`, on the `tool_result` block that it sends back to Claude. Note the two spellings: `isError` is the name on the MCP result, and `is_error` is the name on the block sent to Claude. Keep your `begin`...`rescue` blocks in addition to this check.